A coworking operator rents floors from building owners and sublets offices to small teams. Its developer wants Claude to summarize every sublease agreement, but he is unsure which points a useful summary should cover.

For legal summarization with Claude, the wanted details should be identified up front, since Claude can find it hard to choose them without clear direction. This Python list is an example for a sublease agreement:

```python
details_to_extract = [
    "Parties involved (sublessor, sublessee, and original lessor)",
    "Property details (address, description, and permitted use)",
    "Term and rent (start date, end date, monthly rent, and security deposit)",
    "Responsibilities (utilities, maintenance, and repairs)",
    "Consent and notices (landlord's consent, and notice requirements)",
    "Special provisions (furniture, parking, and subletting restrictions)",
]
```

Its six categories cover who is involved, what the property is, how long the term runs and what it costs, who handles upkeep, which consents and notices apply, and any special provisions.